**My chart of hourly Claude usage skips the overnight hours and runs backwards. Bug in the API?**

Both behaviors are expected in the Usage and Cost Analytics API (beta). A bucket with no activity has no row at all, so quiet hours are simply absent, and your charting code has to fill those gaps itself.

On ordering, rows are ranked by whatever `order_by` names, largest first. When `time_bucket_width` is set, `order_by=time` turns the result into a time series, and the newest bucket comes first. Add `order=asc` to start from the oldest bucket:

```
GET /v1/organizations/analytics/usage?starting_at=<start>&ending_at=<end>&time_bucket_width=1h&order_by=time&order=asc
```

Keep `ending_at` in the request, since a bucket width requires it.